**Simple pass/fail wrapper for Zoom API calls in JavaScript?**

The testing guide in the Zoom plugin (a partner-built Claude plugin in Anthropic's knowledge-work-plugins repository) supplies one, called `testAPICall(name, fn)`:

```javascript
async function testAPICall(name, fn) {
  console.log(`Testing: ${name}`);
  try {
    const result = await fn();
    console.log(`Pass: ${name}`);
    return result;
  } catch (error) {
    console.error(`Fail: ${name}:`, error.message);
    throw error;
  }
}
```

You give it a label and a function that makes the call. It prints "Testing:" with the label and awaits the function. On success it logs "Pass" and returns the result. On failure it logs "Fail" together with `error.message`, then rethrows the error so that the caller still receives it.